**Simple filtering in email-agent listeners**

Simple filtering is the non-AI option described by the listener-creator skill in the email-agent demo of Anthropic's claude-agent-sdk-demos repository. The skill says a listener should use it in place of `context.callAgent()` in three cases: checking an exact sender or recipient, basic pattern matching on email fields (for example "from specific domain"), and identity-based triggers such as all emails from one person. A sender check in the skill's example handler looks like this:

```typescript
if (!email.from.includes("example@email.com")) return;
```